A bike shop owner uploads a spreadsheet of what is in the back room and asks when her inner tubes will run out. Nothing in the file says when anyone counted.

The inventory-planner skill in Anthropic's small-business plugin treats a stock count with no as-of date as a trap. Everything downstream is stock divided by velocity (units sold per day), so a two-week-old count on a fast-selling item produces a stockout date that has already passed. Taking the count at face value and projecting from today is the mistake.

The skill tells Claude to ask when the count was taken. If it dates from the 1st and today is the 15th, Claude is to either net out two weeks of sales or ask for a fresh count on the fast movers, and to say which of the two it did.